**Recording what was actually removed**

Kwame maintains a change log for his newsroom's tooling. His script takes workspaces off the list of a telemetry destination, where spans are sent, and it currently logs only the IDs it meant to send. He would rather log what the server confirmed.

The Claude API's Remove a Telemetry Destination Workspace endpoint (`DELETE /v1/organizations/telemetry_destinations/{destination_id}/workspaces/{workspace_id}`) answers a successful call with status 200 and a `DeletedTelemetryDestinationWorkspace` object:

```json
{
  "telemetry_destination_id": "telemetry_destination_id",
  "type": "telemetry_destination_workspace_deleted",
  "workspace_id": "workspace_id"
}
```

The object confirms that a workspace left the destination's list. `type` is `"telemetry_destination_workspace_deleted"`, `telemetry_destination_id` holds the destination's `tdst_...` ID, and `workspace_id` holds the `wrkspc_...` ID of the workspace that was removed. Kwame checks `type` and then writes both returned IDs to his log. The response names the destination `telemetry_destination_id`, while the path calls it `destination_id`.